**Chat in our third-party Claude Desktop used to ask permission at every step of analyzing an attachment. It stopped. Is that a bug, and can I get the prompts back?**

It was a deliberate change. In third-party (3P) deployments, Claude Desktop v2.110.0 (2026-09-15) changed Chat to stop asking for approval when Claude hands back a file it produced. With advanced file analysis on (`chatAdvancedFileAnalysisEnabled`), Chat also stopped asking at each step of analyzing an attached file. This matched Cowork's behavior. Connector actions still ask. To keep the per-step prompt in Chat and Cowork, add `"Bash": "ask"` to `builtinToolPolicy`:

```json
{ "builtinToolPolicy": { "Bash": "ask" } }
```